**`thinking.display` on Claude Opus 4.6, Sonnet 4.6, Opus 4.5 and Haiku 4.5**

`thinking.display` sets which text the thinking blocks of a Claude API response hold. On Claude Opus 4.6, Claude Sonnet 4.6, Claude Opus 4.5 and Claude Haiku 4.5, its default is `"summarized"`, so reasoning blocks contain summary text. Keeping that text out takes an explicit value, shown here for Claude Sonnet 4.6:

```json
{"thinking": {"type": "adaptive", "display": "omitted"}}
```

The choice leaves billing, the signature and what Claude generates unchanged.